**Exercises: Claude federation issuers and rules for AWS STS tokens**

With Workload Identity Federation (WIF), AWS workloads exchange tokens from STS `GetWebIdentityToken` to call the Claude API. A federation issuer identifies the token signer, and a federation rule maps matching tokens to an Anthropic service account.

**1. Which `jwks` type does the issuer take, and why?**

It takes `discovery`, because the account's STS issuer URL exposes a public JWKS endpoint:

```json
{
  "name": "aws-sts",
  "issuer_url": "https://<uuid>.tokens.sts.global.api.aws",
  "jwks": { "type": "discovery" }
}
```

**2. One role, `inference-worker` in account `123456789012`, needs access. Write the rule.**

```json
{
  "name": "prod-inference",
  "issuer_id": "fdis_...",
  "match": {
    "subject_prefix": "arn:aws:iam::123456789012:role/inference-worker",
    "audience": "https://api.anthropic.com"
  },
  "target": { "type": "service_account", "service_account_id": "svac_..." },
  "workspace_id": "wrkspc_...",
  "oauth_scope": "workspace:developer",
  "token_lifetime_seconds": 600
}
```

**3. A colleague suggests `arn:aws:iam::123456789012:role/*` in case the role is renamed someday. Accept it?**

No. Only one role needs access here, so the exact ARN stays. Broaden `subject_prefix` only if multiple IAM roles should map to the same Anthropic service account, and otherwise make the rule as specific as the workload allows.

**4. The rule should also check a tag passed with the token request. What makes that possible?**

The STS token includes a claim named `https://sts.amazonaws.com/`, and any `request_tags` the caller passed appear there. A Common Expression Language (CEL) `condition` on the rule can match on them.

**5. What else does that claim offer a CEL condition?**

It also carries `aws_account`, `org_id`, and `principal_id`.